The platform coverage of task budgets, a beta that hands Claude an advisory token allowance for an agentic loop, runs as follows: the Claude API, Claude Platform on AWS, Claude Models on Google Cloud (Anthropic managed), Claude Models on Google Cloud (Google managed), Microsoft Foundry (hosted on Anthropic) and Microsoft Foundry (hosted on Azure). On each of them the feature is reached through the Messages API and has beta status. The supported models differ from one platform to another, so a model listed in one place may be missing in another.